Caching is part of how the `github_repository` resource behaves in Claude Managed Agents (beta). The resource clones a GitHub repository into the session container during initialization, before the agent begins execution, and the platform caches that repository. As a result, future sessions that mount the same repository start faster than they would without the cache.